Each time Ingrid redeploys the service that launches her Claude Code runners, any startup script in progress is cut off halfway.

That is the default behavior of the Claude Code self-hosted orchestrator, in public beta on Team and Enterprise plans. With `--shutdown-drain-sec` at `0`, running hooks are stopped immediately on `SIGTERM`. Setting a number changes the sequence. The orchestrator stops polling for spawn requests, gives running `spawn-runner` hooks and any unanswered poll up to that many seconds to finish, and then stops whatever remains.

```
claude self-hosted-runner orchestrator --hooks-dir /etc/claude/hooks --shutdown-drain-sec 90
```

The largest accepted value is `3600`, and the orchestrator enforces that maximum at startup. Ingrid needs Claude Code v2.1.299 or later for the flag.